**Is tool output safe once it reaches Claude's script?**

*My tool fetches text from third-party sites and also passes through whatever users type. Claude calls it from code on the Claude API. It's only data, so is there anything to worry about?*

Yes: code injection. Under programmatic tool calling, where Claude's code in the code execution container (`code_execution_20260120` or later) invokes your user-defined tools, results arrive in the running code as strings. A string can carry anything, code snippets and executable commands included, and the execution environment might process them.

The risk arises if that output gets interpreted or run as code. Your tool draws on both external sources and user input, which are the two cases that call for care, so validate its results before they are used.